**Commit first, request the verdict second**

An unwritten patch is lost if the session stops while a reviewer model is still working, whereas a committed one remains. For that reason an executor model on the Claude Messages API is prompted to write its file, save its result or commit its change before asking for a last opinion. On hard coding and agent tasks, that last opinion is valuable once the transcript holds the file writes and test outputs. The instruction belongs to Anthropic's suggested timing block for the beta advisor tool (`advisor_20260301`).